When Claude can't open an allowed site in a third-party (3P) Claude Desktop deployment where `builtinBrowserDefaultDomainPolicy` is `block`, the site may also be on the blocked list, and taking it off is the fix. Since v19.9903.0 (2026-12-10), that list has been enforced under the `block` policy too. The list is the `builtinBrowserBlockedDomains` setting.